**Q: Is there a full example config for clearing plus compaction that I can paste into production?**

A full example exists, but its numbers are not meant for production. The Claude Cookbook (March 20, 2026) combined tool-result clearing, which drops old tool results, with compaction, which summarizes the conversation, using this Python configuration for the Claude API:

```python
betas = ["context-management-2025-06-27", "compact-2026-01-12"]
context_management = {
    "edits": [
        {
            "type": "clear_tool_uses_20250919",
            "trigger": {"type": "input_tokens", "value": 200_000},
            "keep": {"type": "tool_uses", "value": 6},
            "clear_at_least": {"type": "input_tokens", "value": 30_000},
            "exclude_tools": ["memory"],
        },
        {
            "type": "compact_20260112",
            "trigger": {"type": "input_tokens", "value": 180_000},
        },
    ],
}
```

The values were tuned for demo visibility, so that clearing, compaction and the memory tool would all activate in a single run. Reuse the structure, then set the thresholds from your own agent's context-growth pattern.